**Follow-up questions with the observability agent's `send_query`: possible?**

Yes. Pass `continue_conversation=True` on the follow-up call. `send_query` is the async helper in the `observability_agent/agent.py` module of the Claude Cookbook observability agent notebook (September 12, 2025). It wraps a Python Claude Agent SDK agent that reads GitHub through an MCP (Model Context Protocol) server. The first call is made as usual, and the second continues that conversation to dig deeper:

```python
from observability_agent.agent import send_query

result1 = await send_query("What's the current CI status for facebook/react?")

result2 = await send_query(
    "Are there any flaky tests in the recent failures? You can only make one tool call.",
    continue_conversation=True,
)
```

The second prompt asks about "the recent failures" without naming the repository again.